Organization model restrictions, set by Claude Enterprise admins in the claude.ai admin console, can't disable Haiku models. Haiku is always available, which leaves each member with at least one usable model. After an admin changes model access, new requests follow the change within about a minute. The `/model` picker in Claude Code is slower to update and shows the change only when the next session starts. The feature requires Claude Code v2.1.187 or later.